**A check that never passes, skill or no skill**

Suppose you grade every run of an Agent Skill evaluation and one pass/fail statement about the output comes back FAIL each time, whether or not the skill was used. That result directs attention to the test itself. Its demand may be beyond what the model is able to do, the test case may be overly difficult, or the check may be aimed at the wrong property. This pattern is an assertion that always fails in both configurations, and it should be repaired ahead of the next eval iteration.